Knowing a classic claude.ai project's ID doesn't lead to the ID of the project it was upgraded into, because no field connects them. A developer calling the beta project tag endpoints has to look elsewhere: the CSV export of spend by project, the Claude Enterprise Analytics API, or the Compliance API. The new project's claude.ai URL also works, where the text following `/project/`, up to any question mark, is the upgraded project's ID.